**Q: I coach science teachers and want a checklist. What has to appear in every science lesson the k12-lesson-differentiation skill produces?**

Rule R5 of the science reference in Anthropic's `k12-lesson-differentiation` skill, titled "Required pedagogical infrastructure," requires five elements in every differentiated science lesson, embedded inline within the lesson plan:

1. A formative check
2. An anchor activity for early finishers
3. Flexible-grouping language
4. Per-level misconception notes
5. A sensemaking conflict prompt, which surfaces the tension between what students previously thought and what they observe

All five are mandatory. The anchor activity is also printed on all three student worksheets.